**Tasks suited to computer use in the Claude Code CLI**

Computer use handles work that requires a GUI and would normally mean leaving the terminal. Claude can build and validate a native app, such as a Swift macOS menu bar app. It can debug a visual or layout issue by reproducing it, taking a screenshot, patching the code, and verifying the fix. It can also drive GUI-only tools: design tools, hardware control panels, the iOS Simulator, or proprietary apps lacking a CLI or API. The feature requires macOS 14 or later and an interactive session on Pro, Max, or Ultra, or on Team or Enterprise in public beta.